**Covering every mod without naming a plugin**

In Claude Code, a mod's hook can run for all mods without mentioning `plugin`, provided two things are true: the event name is a wildcard such as `'*'` or `'ui.*'`, and no filter object is passed to `on`. Adding a filter changes this, because other mods are then included only when the filter has `plugin` in it. The filter is what Claude Code calls a matcher, so the case that reaches every mod unaided is a wildcard hook with no matcher.

```javascript
on('ui.*', async ($, e, next) => {
  return next(e)
})
```